The earnings-preview-beta skill in the S&P Global plugin (GitHub repository anthropics/financial-services) produces its report as a single self-contained HTML file. CSS is embedded in the file, with no external stylesheets. Interactive charts use Chart.js, which is loaded from a CDN. The layout is responsive so that it works on screens and in print, and the target length is 4-5 printed pages. Print-friendly styles sit in an `@media print` block:

```css
@media print {
  body { font-size: 11px; }
  .page { padding: 16px; max-width: none; }
  .chart-container { break-inside: avoid; }
  table { break-inside: avoid; }
  .page-break { margin-top: 0; }
  .no-print { display: none; }
}
```